**Claude Cowork OpenTelemetry export**

Claude Cowork's OpenTelemetry export sends telemetry about Cowork activity to an organization's observability stack, and it includes prompt content by default. An organization whose policy requires it should filter that content in its collector. Claude Code behaves differently: its telemetry is operational data by default, and logging prompts is an opt-in. OpenTelemetry export is optional in a Claude Enterprise rollout, and the Compliance API is the record to rely on for content.